`ZOOM_MEETING_PASSWORD` holds the meeting passcode, as listed in the iOS Meeting SDK reference of the partner-built Zoom plugin in anthropics/knowledge-work-plugins. The reference marks it "Conditional", unlike variables such as `ZOOM_SDK_KEY` that are marked as required outright, so it is not needed in every case. Its value comes from the Zoom invite details or from the Meetings API.